**The `strict` field in a custom tool definition**

`strict: true` turns on strict tool use in the Claude API. You add it to the definition of a custom tool, which is a tool whose schema you write, and Claude's calls to that tool then follow your schema. In the Python SDK, the definition looks like this:

```python
tools = [
    {
        "name": "get_weather",
        "description": "Get the current weather for a given location.",
        "strict": True,
        "input_schema": {
            "type": "object",
            "properties": {"location": {"type": "string"}},
            "required": ["location"],
        },
    }
]
```